**Getting fewer questions during a file cleanup**

If you already know that `.tmp` files or duplicate downloads are never worth keeping, saying that in your first message lets a cleanup proceed with fewer interruptions. Specific rules about what to keep and what counts as junk let more of the work happen without a check-in. This matters for file-organizing tasks in Claude Desktop, because Claude will ask you before it deletes something that appears important.